Two questions help a teacher apply personal values to AI: "What won't I hand to AI?" and "What counts as useful in my practice?" One teacher might keep relational feedback for themselves while treating AI as useful when it helps students get unstuck. Answering these questions links AI use to values that are already shaping how the teacher teaches. This advice is one of the key takeaways of the ethics lesson in Claude Academy's AI Fluency for K-12 Educators course.